**Finding a stale `claude` alias in shell startup files**

An old alias named `claude` can be left behind in a zsh, bash, or fish configuration file. Claude Code searches for one in `~/.bashrc`, in `~/.config/fish/config.fish`, and in the zsh file, which is `~/.zshrc` unless `ZDOTDIR` is set, in which case it is `$ZDOTDIR/.zshrc`. On macOS the search also takes in one more file: the first of `~/.bash_profile`, `~/.bash_login`, and `~/.profile` that is present. Two commands perform this scan for an outdated alias: `claude doctor` and `claude update`.